The WorkOS setup flow, found within Claude's Identity and access settings, supplies the configuration values that connect Ping Identity to Claude for single sign-on. It provides the ACS URL, the Entity ID, and the SCIM provisioning credentials. Admins obtain these values from the flow itself, and contacting Claude's Support team is not how they are issued.